The maintainer of a game localization tool wants an agent to hand thousands of dialogue lines to helper agents and collect the translations. He has started a spreadsheet to track which model permits this on which platform.

What he needs is dynamic workflows in Claude Managed Agents, where an agent writes a program (a workflow) that runs many agents and merges what they return. The support listing is simpler than his spreadsheet. For dynamic workflows, the Managed Agents API is listed as beta for all models, and a single listing covers the Claude API, Claude Platform on AWS, and Claude Models on Google Cloud (Anthropic managed).

Supported model IDs include `claude-sonnet-5-6`, `claude-opus-4-8` and `claude-haiku-4-5-20251001`. To use the feature, he sends the beta header `managed-agents-2026-04-01` and turns on the `workflows` setting in the agent's `multiagent` block.